**Desktop scheduled tasks in Claude Code**

A Desktop scheduled task runs Claude Code work on your own machine, so the machine has to be on. It does not need an open session, it persists across restarts, and it can access local files. Its MCP servers come from config files and connectors, and permission prompts are configurable per task. The minimum interval depends on how the schedule is set: 1 minute when Claude sets it, and 1 hour in the forms.